**Google-managed Claude deployment, terms not accepted yet. What are my options for requests that shouldn't get zero data retention?**

On Claude Models on Google Cloud (Google managed), you have two.

The first is a new project. Set it up to meet the 30-day data retention requirement of the models it uses, and ask your Anthropic account team to keep zero data retention (ZDR) off it. Don't link it in the Verification Portal until they confirm.

The second is available before you accept the Platform Zero Data Retention terms: ask the account team to keep ZDR off an already linked project that those requests use. The whole project then has to meet the same retention requirement, and you wait for the team's confirmation before accepting.